Before a rollout to the research team, an IT architect at a consulting firm gets two questions: will Claude in Excel be able to look things up online, and will it be able to run code? He wants to give a flat yes or no.

The firm plans to deploy the Claude for M365 add-ins without individual Claude accounts, through a third-party platform: Amazon Bedrock, Google Cloud Vertex AI, Microsoft Foundry, or an LLM gateway. The features in question are web search and code execution, and no single answer covers every such deployment. Their availability depends on where the organization's gateway or cloud provider sends requests.

The architect therefore identifies where the firm's requests end up before promising either feature. Dictation, working across apps, and icon search in PowerPoint are a simpler case, since they aren't available through third-party platforms.